Donated clothing at a thrift-store chain gets photographed at the sorting table. For each photo, the chain's Go service sends Claude the image, a long house style guide that it caches, and a tool definition for recording size and category. The developer wants to process the backlog overnight at a lower price but assumes a bulk job accepts only plain text prompts.

That assumption is wrong. The Message Batches API on Claude Platform runs Messages API requests asynchronously at 50% of standard prices, and most Messages API features work inside it, including vision, tools and caching. The photo, the cached guide and the tool can all stay in each request submitted through the Go SDK's `client.Messages.Batches.New`.

The exceptions are few. A batch request can't set `stream`, `speed`, `fallbacks` or `max_tokens: 0`, and it can't use async tools (the wait tool, or `status` on a `tool_result`).